**I've been running MCP servers for a while and finally listed one as a connector in Anthropic's directory. Can I tell which of my tools get called, and whether the server is failing for people?**

Yes. A connector, which points Claude at an MCP server that you build and host, gets a dashboard in the developer portal when it's listed in Anthropic's directory. The dashboard shows server health, usage split by product, usage split by tool, and an error breakdown. Usage by tool answers your first question, while server health and the error breakdown address the second. If you also list a plugin that references the server, that plugin's portal figures cover installs, versions, skill and MCP server runs, and error rates.